**Blocking `javascript:` and `file:` URLs in a Claude-driven browser**

Nothing in the Claude API screens the addresses that Claude asks a browser to open, so refusing `javascript:`, `file:`, `data:`, `chrome:` and similar schemes is the application's job. Only `http` and `https` should pass, and anything else gets an error result. Before that test, let `"back"`, `"forward"` and `"reload"` through as history keywords and assume `https://` when no scheme is given. Determine the scheme by running a URL parser, not by matching the start of the string. All of this logic belongs in the handler for `navigate`, a member of the browser use tool.